The date 2026-08-17 marks a change in what the Claude platform's organization Analytics API counts as artifact activity. Days earlier than that hold only claude.ai chat artifacts. Starting on that day, artifacts from Claude Code and from Cowork are counted too, and both fall under the `text/html` MIME type. This boundary applies to the daily buckets returned as `AnalyticsArtifactActivity` objects.